Accepting `id` or `name` as alternative arguments to one tool is the flexible input pattern demonstrated for SEP-2106, the Final Model Context Protocol (MCP) proposal created on 2026-01-06 that loosened tool schemas toward JSON Schema 2020-12. The demo tool with this behavior is `find-by-id-or-name`, found in the `everything` server on the branch `olaservo/servers@sep-834-json-schema-2020-12`. It covers the input side of the proposal, while its two companions, `get-weather-forecast` and `get-count`, show results returned as a raw array and a raw number.